# Retrospective: building an equipment-manual assistant with Claude on Amazon Bedrock

The assistant answers technicians' questions about PDF manuals, using Claude on Bedrock's `bedrock-runtime` endpoint. Four platform rules shaped the build.

**PDFs did not decide the API.** `bedrock-runtime` offers two APIs, Converse and InvokeModel, and PDF input works through either. We began on Converse. We moved to InvokeModel once we wanted mid-conversation system messages and compaction on demand, since both need InvokeModel and a model that supports them.

**Megabytes mattered before tokens.** We had planned around the context window, which is 1M tokens for Claude 4.6 and later models and 200k tokens for Claude Opus 4.5, Claude Opus 4.1, Claude Sonnet 4.5 and Claude Haiku 4.5. Bedrock also caps each request payload at 20 MB, and large documents or many images can reach that cap ahead of the token limit. We now measure the request body before sending it.

**A 400 error traced to a missing beta.** Per-message effort, in beta, changes effort partway through a conversation: a `role: "system"` message sets `output_config.effort`. Our first attempt returned `messages.4.output_config: Extra inputs are not permitted`. The number is the system message's index in `messages`. We had left out the `mid-conversation-output-config-2026-07-01` beta. A model without per-message effort support on `bedrock-runtime` can produce the same error, so we check both conditions.

**The compaction beta follows the block.** Compaction on demand, also in beta, answers a request for a summary with one `compaction` content block. Our draft sent the `compact-2026-09-04` beta on the summary request alone. It belongs on every later request that includes the block, so the request builder now adds it whenever the block is present.